**Why a gateway session stayed on Fable 5**

A Claude apps gateway that has not yet been configured for Claude Fable 5.1 rejects that model. For this reason, Claude Code 2.1.257 held two aliases back in gateway sessions: `fable` and `best` went on pointing to Fable 5, an arrangement the changelog described as "for now". Using the newer model through such a session means selecting Fable 5.1 explicitly with this command:

```
/model
```